**A coworker mentioned the Desktop Commander plugin for Claude, and I got the impression its file handling is really just for plain text and source code. Most of my day is spreadsheets, Word documents and PDFs. Have I got that right, or could it work with those too?**

That impression is too narrow. According to its listing in the Claude plugin marketplace, Desktop Commander's file operations span seven kinds of content: text, code, PDF, DOCX, Excel, images, and structured data. PDFs and Excel files are named outright, and DOCX is on the list for your documents. File operations are one of three jobs the listing gives this MCP server, alongside terminal commands and process management.